Whether a new skill gets test cases is the user's decision, with Claude proposing a default based on the type of skill. A skill about writing style or art has subjective output and often does without them. One that transforms files, extracts data, generates code or follows fixed workflow steps has output that can be verified objectively, and test cases help there. This distinction is drawn by the `skill-creator` skill in Anthropic's anthropics/claude-plugins-official GitHub repository.